**Permissions from the Claude Science app**

Permissions granted to the standalone Claude Science app don't carry over to Claude and are set again there. Folders are added from the + menu in the Claude desktop app. Auto or Manual is chosen in the chat box. For connector actions, choose "Always allow" when Claude asks, or make the same choice in Plugins or Customize > Connectors, whichever the sidebar shows. Team and Enterprise admins may limit these options.